Comparable Goal Substitution is Strategy 2 of Problem Inversion Strategies, a reference in the scientific-problem-selection skill of Anthropic's Bio-Research plugin. It is intended for existential threats to a project, meaning cases in which the original goal cannot be achieved. The approach is to achieve a different but equally valuable goal. The reference marks "I failed to do X" as the wrong mindset and "The world needs Y instead, which I CAN do" as the right one.